**A curl command for checking one group's Claude Code managed settings**

*Could someone give me something I can paste in a terminal? I just want to see the Claude Code managed settings for one of our groups without writing a script.*

Set `RBAC_GROUP_ID` to the RBAC Group's ID (it begins with `rbac_group_`) and `ANTHROPIC_API_KEY` to an organization-level Admin API key that has the `read:claude_code_managed_settings` scope. Then call the Claude API:

```bash
curl https://api.anthropic.com/v1/organizations/claude_code/managed_settings/rbac_groups/$RBAC_GROUP_ID \
    -H 'anthropic-version: 2026-10-21' \
    -H 'anthropic-beta: ce-claude-code-managed-settings-2026-10-06' \
    -H "Authorization: Bearer $ANTHROPIC_API_KEY"
```

Keep the `anthropic-beta` line, because the request returns `404` without it. You also get `404` if your organization is not enabled for the beta. The Claude Code Managed Settings API, which this endpoint belongs to, is in beta and available to Claude Enterprise organizations only.